**My Claude Code sessions used to pick up quickly after a twenty-minute break. Since I passed my plan's limit and started on usage credits, the first reply back is slow. Did something change?**

Yes, the prompt cache's time to live (TTL) changed. Within a Claude subscription's included usage, Claude Code requests a one-hour cache for the main conversation. Once you exceed the plan's usage limit and Claude Code draws on usage credits, you're billed for that usage, so it drops the main conversation to the five-minute TTL, which has a lower rate for cache writes. After twenty idle minutes, the full input is recomputed.

Keeping the hour on usage credits means choosing it yourself: set `promptCacheTtl` to `1h` (Claude Code v2.1.242 or later). One-hour cache writes cost more.